An application streaming from the Claude API with the server-side fallback beta may find that the very first event reports the fallback model instead of the model it requested. That happens when the refusal occurred before any output was produced, and it also happens with sticky routing. Code that tracks the answering model should therefore take its starting value from the stream's first event, `message_start`, which the Python SDK exposes as `event.message.model`.